A developer on a code-review tool detached the final workspace from the team's Google Cloud bucket, saw its status change, and wrote a poller to wait for "finished."

That status is no completion signal. With Enterprise Frontier Safeguards (EFS, in beta) customer-owned storage, the bucket's External Storage, which is Anthropic's record of the bucket in the Admin API, becomes `draining` after the last detach (**Draining** in the Claude Console). It can show early and has no end date.

Watch the bucket itself. Send test requests with no sensitive data from each workspace, and list the `slab/` folder, where Sealed Safety Data arrives, until no new objects appear:

```bash
gcloud storage ls --recursive --long gs://acme-claude-retention/8a3f2c1e-5b7d-4e9a-a1c6-2f4e8d0b7c35/safeguards-data/slab/
```

Substitute your own bucket name and Anthropic organization ID. Keep the bucket and Anthropic's access in place until the Anthropic account team confirms that Anthropic has stopped using it.